Status `404` on a Claude Enterprise Plugins API read that names an organization in the `organization_id` query parameter has these causes:

- The named organization is not under the key's parent organization.
- The Plugins API is not available to the named organization.
- The key cannot read linked organizations and names an organization other than its own.

Separately, a key with no organization of its own receives `404` on all requests while the Compliance API is off.